**Entering `acceptEdits` mode**

`acceptEdits`, the Claude Code permission mode that lets Claude edit files in your working directory without prompting, has two entry points in the CLI. In a session that is already running in Manual mode (config value `default`), one press of `Shift+Tab` switches to it. To begin a new session with the mode already on, pass it as the value of the `--permission-mode` flag:

```bash
claude --permission-mode acceptEdits
```